**`continuation_only` and `temporarily_unavailable`: two recoverable reasons**

`continuation_only` is reported by Claude's fallback credit beta when server tools ran before a refusal and the retry failed to continue the refused response. Adding the refused `content` to the retry redeems the credit token, as long as its 5 minutes haven't passed. `temporarily_unavailable` is reported when the token couldn't be checked at all. That one calls for no edit: send the same request again within the same 5-minute lifetime. Both values appear as the `reason` in the `usage.fallback_credit` outcome object.